Every request Devon's Python service sends to Claude begins with the same pasted block of house rules. He would rather keep Claude Code's standard instructions and add his rules once; a second service has a very long instruction document stored on disk.

The `system_prompt` field of `ClaudeAgentOptions` in the Python Agent SDK, `None` by default, accepts four forms:

- A string, for a custom prompt.
- `{"type": "preset", "preset": "claude_code"}`, for Claude Code's system prompt, with an optional `"append"`.
- `{"type": "custom", "prompt": "..."}`, for a custom prompt that can also set `"snapshot"`.
- `{"type": "file", "path": "..."}`, to load a large prompt from disk.

```python
from claude_agent_sdk import ClaudeAgentOptions

first = ClaudeAgentOptions(
    system_prompt={
        "type": "preset",
        "preset": "claude_code",
        "append": "Write a docstring for every function.",
    }
)
second = ClaudeAgentOptions(
    system_prompt={"type": "file", "path": "prompts/handbook.txt"}
)
```

Devon uses the preset for the first service and the file form for the second.